Labeling a traced Claude API request with the conversation it belongs to takes one extra argument in PHP. An ordinary `$client->messages->create()` call in the Anthropic PHP SDK keeps its `maxTokens`, `messages` and `model` arguments unchanged and gains a fourth, `requestOptions`, which holds options for that call alone. Within it, the `openTelemetry` key holds an array, and the ID, for example `conv_42`, goes under `conversationId`.

```php
$reply = $client->messages->create(
    maxTokens: 1024,
    messages: [['role' => 'user', 'content' => 'Draft a release note']],
    model: 'claude-opus-5-6',
    requestOptions: ['openTelemetry' => ['conversationId' => 'conv_42']],
);
```